`initial_events.user_define_outcome.rubric.text.content` is the String that holds an inline grading rubric in the `anthropic_beta_deployment` resource of the Anthropic Terraform provider. It may be written as plain text or as markdown, and in either case the grader treats it as freeform text. Its length is capped at 262144 characters.

```terraform
rubric = {
  text = {
    content = "The report lists every order and ends with a total."
  }
}
```